**Pitfall: treating `medium` as one setting across Claude models**

*The mistake.* A shared configuration pins every coding agent to `medium` effort on the theory that it is the neutral choice. Effort controls how a request trades cost for intelligence, and the same label sits in a different place relative to each model's default.

*What `medium` means per model.* For Claude Opus 5.5, `medium` is the default, so pinning it changes nothing. For Claude Sonnet 5.5 and Claude Fable 5.1 it is a step below the default of `high`. The same holds for Claude Fable 5.2 on the Messages API, where the default is `high`.

*What the step cost.* On Anthropic's internal agentic-coding benchmark, 370 repository tasks graded by their own tests, Claude Sonnet 5.5 fell from 77.8% at `high` to 62.7% at `medium`. Spend dropped from $0.33 to $0.16 USD per attempt, or about 48% of the default cost, in exchange for roughly 15 points. Both levels were run with one attempt per task on September 24, 2026.

*The reverse mistake.* Labels do not rank configurations across models either. Claude Opus 5.5 at `low` and Claude Sonnet 5.5 at `high` sound far apart, yet they landed close together: 74.8% for $0.35 and 77.8% for $0.33. Each of those came from a single attempt per task, with 369 of the 370 tasks scored.

*The fix.* Store effort per model rather than globally, note each model's default beside it, and treat a model and its effort level as one unit when you compare results.